**Decision guide: adopting the self-hosted Agent Proxy for Claude Code**

The self-hosted Agent Proxy is Anthropic's beta proxy for Claude Code sessions on self-hosted runners. The questions below cover the conditions and warnings that Anthropic attaches to it.

**1. Is the organization on the right account type?** The beta is open to eligible Team and Enterprise organizations. Anthropic's word is "eligible", so the account type alone does not settle the question.

**2. Does Claude Code run on self-hosted runners?** The beta is meant for organizations that run Claude Code on runners they host themselves.

**3. Is Claude Tag set up?** The Agent Proxy needs Claude Tag, so an organization without it has that setup to complete.

**4. Is the data sent to Anthropic understood?** Running the proxy in the organization's own network does not stop all session data from reaching Anthropic. Some of it still does, and among that data are request details that can contain cookies or API keys. Anthropic points readers to its description of what the proxy sends.

**5. Are the runners limited to the proxy?** This depends on the organization's network rules. Where no such rules restrict the self-hosted runners to the Agent Proxy, Claude Code sessions are able to connect directly to other hosts.

The first three questions determine whether the beta is available. The last two concern how it behaves once it is running.